**Q: Funny thing: my Ruby script works on my laptop with no project variable set at all, using `Anthropic::GoogleCloudClient.new`. Where is it getting a project from, and will that happen everywhere?**

Most likely from Application Default Credentials, Google's mechanism for finding the active credential. The beta SDK clients for Claude Models on Google Cloud (Anthropic managed) look for the project ID in four places and use the first one found:

1. A value passed to the constructor (`project` in Ruby).
2. `ANTHROPIC_GOOGLE_CLOUD_PROJECT`.
3. `GOOGLE_CLOUD_PROJECT`.
4. The project that Application Default Credentials reports.

Don't count on step 4 everywhere. It works only when the credential type carries a project, so another environment with a different kind of credential may have nothing to report. Setting `ANTHROPIC_GOOGLE_CLOUD_PROJECT` removes that dependence.